The Investment Summary is the Page 1 content of a report built with the initiating-coverage skill from Anthropic's financial-services repository. It is 500-700 words long, contains 3-4 detailed bullets with bold headers, and serves as a complete synthesis of all findings. Although it opens the document, the skill's Task 5 (Report Assembly) instructions tell Claude to write it last, after the full analysis is complete.